# Questions from a Workshop on Prompting Claude

*I am staring at an empty editor. Can something write the first prompt for me?*

Yes. The Claude Cookbook contains a metaprompt recipe, a notebook that generates prompts, meant for developers who have no first draft. It lives in the GitHub repository `anthropics/claude-cookbooks` under the path `misc/metaprompt.ipynb`, and Anthropic links to it in Google Colab.

*A colleague mentioned XML structuring and prompt chaining. Are those taught in separate places?*

No, one reference holds them both. Anthropic's "Prompting best practices" covers every Claude prompting technique. Its range includes clarity, examples, XML structuring, role prompting, thinking and prompt chaining.

*I want to get better at writing prompts in general, not just learn what is particular to Claude. What should I read?*

Anthropic has a blog post on best practices for prompt engineering that addresses the general craft beyond Claude-specific techniques. The address is `https://claude.com/blog/best-practices-for-prompt-engineering`.

*Reading long pages doesn't stick for me. Is there something small that I can work through by hand?*

The Google Sheets prompting tutorial suits that preference. It is an interactive spreadsheet and a lighter-weight version of Anthropic's prompt engineering tutorial. Interactive learners can use it as their starting point.

*How do these four resources differ in purpose?*

The metaprompt notebook produces a draft to work on. "Prompting best practices" supplies the techniques for improving that draft with Claude. The blog post widens the view to prompt engineering as a general skill, and the spreadsheet gives interactive practice in a lighter form.